**Pigeonhole early exit in the math-olympiad skill**

The "pigeonhole early exit" is a rule in the math-olympiad skill (anthropics/claude-plugins-official) for its vote of up to 5 verifier agents on a proof. No more verifiers are launched once the outcome is decided. Two HOLE FOUND verdicts mean the proof is refuted, and four HOLDS verdicts mean it is confirmed. After 3 verifiers, a tally of 2 HOLDS and 1 HOLE leaves the outcome undecided, so 2 more are launched. A tally of 3 HOLDS and 0 HOLE calls for 1 more.